A student named Tobias asks his homemade market bot "What's the S&P 500 at today?" and gets no price, only a request to run his function. He wonders what to do with it.

This is the client tool flow of the Claude Messages API (beta `POST /v1/messages`), in which the caller executes the tool. With a `get_stock_price` tool defined in `tools`, the response may hold a `tool_use` block:

```json
{
  "type": "tool_use",
  "id": "toolu_01D7FLrfh4GYq7yT1ULFeyMV",
  "name": "get_stock_price",
  "input": { "ticker": "^GSPC" }
}
```

Tobias runs his function with `{"ticker": "^GSPC"}`. He can then optionally return the outcome in a subsequent `user` message as a `tool_result` block, whose `tool_use_id` matches the `id` of the `tool_use` block:

```json
{
  "type": "tool_result",
  "tool_use_id": "toolu_01D7FLrfh4GYq7yT1ULFeyMV",
  "content": "259.75 USD"
}
```